Editing a Claude setting can end an attestation that nobody touched on the Security posture page in claude.ai. The person's recorded statement stops being in effect when the control's current value changes, provided the control is an automatic one (decided by a check against the recommended value) or an information-only one (no recommended value). Fixing a gap can have the same effect: on some automatic controls, though not all, a passing check ends an attestation of Accepted risk, `accepted_risk`.